The labels on self-hosted Claude Managed Agents settings describe where each one may be set. "File only" means that no environment variable exists for it. "Environment only" means that the server won't start if the setting appears in the YAML settings file. A label such as "`bedrock` only" ties a setting to one provider, store, or secret manager, and setting it while a different one is in use also prevents startup. An unknown key in the file stops startup too, with an error that gives the key's location.